An account manager at a managed service provider has a quarterly meeting with a client who is not technical. He has plenty of raw device records and closed tickets, but nothing the client would sit down and read. He also wants to show which warnings led to which support requests.

Both needs match what the listing for the LogMeIn Resolve connector for Claude describes as its strongest ground. The listing says the connector is most valuable where endpoint data meets everything around it, and it gives two examples. One is correlating an alert with the ticket it produced. The other is turning device and ticket history into a report a client can read. With a LogMeIn Resolve account and the connector added to Claude, the account manager can ask for either in plain language.